Firmware engineers at a smart-thermostat company paste functions into a chat window, read Claude's suggestions and retype the fixes in their editor. The tooling lead wants to remove the copying and have changes made in the repository itself.

The text editor tool on Claude Platform suits this goal, because it lets Claude work directly with a code base by viewing and modifying files. The lead provides it through the Messages API under the name `str_replace_based_edit_tool`, handles its `view`, `str_replace`, `create` and `insert` commands, and can build it into the team's development tools or IDE.

The same tool supports several further projects. A code review system has Claude review code and make improvements. A debugging assistant helps diagnose and fix issues. File format conversion turns files from one format into another, and automated workflows can have Claude document the code.